A two-letter language code without a region, or the fallback value `other` or `unknown`, reaches Anthropic when Claude edits a list in Word through the Claude for M365 add-in. It describes the language of Office's menus, and the two-letter form is used only for languages the add-in lists. The one metric that holds this value is the Word metric that counts Claude's edits, and only for list edits. It is absent from every other metric, from usage events, and from the traces and logs Anthropic receives. Separately, the metric value that says what Word's error message matches can reveal that Word's messages are in English.